**`run_prompt`, `run_test_case` and `run_eval`**

`run_prompt`, `run_test_case` and `run_eval` are the three Python functions that form the core evaluation pipeline in the Claude Academy course "Building with the Claude API". Each has one responsibility: `run_prompt` runs a single prompt, `run_test_case` runs and grades a single test case, and `run_eval` coordinates the whole dataset. The helpers `add_user_message` and `chat` come from the course, and the score of 10 is a placeholder until grading exists.

```python
def run_prompt(test_case):
    prompt = f"""
Please solve the following task:

{test_case["task"]}
"""
    messages = []
    add_user_message(messages, prompt)
    output = chat(messages)
    return output

def run_test_case(test_case):
    output = run_prompt(test_case)
    # TODO - Grading
    score = 10
    return {"output": output, "test_case": test_case, "score": score}

def run_eval(dataset):
    results = []
    for test_case in dataset:
        result = run_test_case(test_case)
        results.append(result)
    return results
```